**Q: I'm writing my first Claude Code hook, and it runs after someone answers an MCP server's form. What data does my script get to work with?**

That event is `ElicitationResult`. A command hook reads JSON on stdin containing the common input fields, such as `session_id`, `transcript_path`, `cwd` and `hook_event_name`, plus `mcp_server_name` and `action`. Three more fields are optional: `mode`, `elicitation_id` and `content`, so your script shouldn't assume that they are present. Here a user accepted a form and entered a username:

```json
{
  "session_id": "abc123",
  "transcript_path": "/Users/.../.claude/projects/.../00893aaf-19fa-41d2-8238-13269b9b3ca0.jsonl",
  "cwd": "/Users/...",
  "hook_event_name": "ElicitationResult",
  "mcp_server_name": "my-mcp-server",
  "action": "accept",
  "content": { "username": "alice" },
  "mode": "form"
}
```

The `action` field holds the user's choice, and `content` holds the values they submitted.